**Could someone show the whole flow in Rust: cache my product manual as Claude's system prompt, then confirm it was read from the cache?**

With the Claude API Rust SDK (in beta), it takes three steps. Wrap the text in a `TextBlockParam` marked with `cache_control`, hand it to `params.system(...)` inside an array, and read the usage on the response:

```rust
use anthropic::types::messages::{CacheControl, TextBlockParam};

let system = TextBlockParam::new(product_manual).cache_control(CacheControl::ephemeral());
let message = client.messages().create(params.system([system])).await?;
println!("Read from cache: {:?}", message.usage.cache_read_input_tokens);
```

Note the square brackets in `[system]`. The field `message.usage.cache_read_input_tokens` reports the input tokens read from the prompt cache, and the example prints it with the `{:?}` debug format.